**`rbac_role_permission_added` and `rbac_role_permission_removed`**

`rbac_role_permission_added` and `rbac_role_permission_removed` are Claude Compliance API activity types for permissions on an RBAC (role-based access control) custom role. A request records one activity for each permission it asks to add or remove. That count includes permissions the role already had, for an add, and permissions the role already lacked, for a removal. The design means that a retried request still leaves a complete audit record. Both types filter `GET /v1/compliance/activities` through `activity_types[]`.

```
GET /v1/compliance/activities?activity_types[]=rbac_role_permission_added&activity_types[]=rbac_role_permission_removed
```